macOS won't replace a newer Claude Desktop app with an older package; the installed app stays as it was. This matters in third-party (3P) deployments where an administrator reinstalls over an earlier install so that standard users can update without an administrator prompt. For the deployment to take effect, the Claude Desktop `.pkg` has to match or exceed the version of the app on that Mac.